Arca Life Sciences, the Claude marketplace plugin titled Arca FDA, Trials & PubMed, lists a broad range of drug information. It covers drug labels, package inserts, prescribing information, boxed warnings, DailyMed, the NDC directory and NDC lookup, and drug shortages. Also included are the Orange Book, the Purple Book, patents and exclusivity, biosimilars, generic drugs, product-specific guidance, postmarketing requirements and published evidence on drug interactions. The listing calls its output research material, not medical advice.